# Decision guide: Claude Console or Admin API for a customer-linked EFS workspace

Claude Platform offers two ways to create a workspace with Enterprise Frontier Safeguards (EFS) that is linked to a customer holding their own Amazon S3 or Google Cloud Storage bucket. Both collect the customer's bucket and any registered key.

**Choose the Claude Console for a manual setup.** Start from **Create workspace** on the Workspaces page. The selections are **Use this workspace exclusively for one of your customers**, **Enterprise Frontier Safeguards**, the customer's bucket under both storage settings, and the customer's key when there is one.

**Choose the Admin API when provisioning from code.** You need a credential that is able to attach storage. The request carries `user_profile_id`, which ties the workspace to the customer, along with the storage fields and the optional key.

The storage choice works the same way on both routes: one registered bucket fills two slots. In the API those slots are `safeguards_storage` and `transcripts_storage`. Java and PHP write them as `safeguardsStorage` and `transcriptsStorage`, while C# and Go capitalize them as `SafeguardsStorage` and `TranscriptsStorage`.

The key is conditional on both routes as well. In the API, `external_key_id` receives the customer's key if you registered one. Its SDK names are `externalKeyId` for Java, `externalKeyID` for PHP, and `ExternalKeyID` for C# and Go.

**Switch to the Console when the API tells you to.** A `baa_confirmation_required` result from the create request means that this workspace should be created through the Claude Console instead.